`edit_document` is an example of a tool that changes data on a Python MCP (Model Context Protocol) server. Its form in the MCP Inspector, the Python MCP SDK's browser-based tester, has three fields: `doc_id` for the document ID, `old_str` for the text to replace, and `new_str` for the new text. A developer fills them in, runs the tool to see if it succeeds, and then runs the read tool again to verify that the changes were applied.